The Montgomery County Food Bank case study, a Claude customer story, describes the level of need in Montgomery County, Texas. It calls the county the fourth-fastest-growing in the United States, a place where master-planned communities sit beside rural food deserts. About one in six residents and one in four children there experience food insecurity, it reports. During a government shutdown, the food bank served its neighbors more than 115,000 times in one month.